**Returning a batch ID on success and `None` on failure**

Submitting a Message Batch may raise an exception, and a Python function can report that to its caller as a printed error plus a `None` return value, with the new batch's `response.id` returned otherwise. That is how the Claude Cookbook example dated October 8, 2024 treats creation errors in the Message Batches API. The mechanism is a `try`/`except` wrapped around the SDK's beta-namespace call `client.beta.messages.batches.create`.

```python
import anthropic

client = anthropic.Anthropic()

def create_complex_batch():
    batch_requests = [
        {
            "custom_id": "simple-question",
            "params": {
                "model": "claude-sonnet-5-5",
                "max_tokens": 1024,
                "messages": [{"role": "user", "content": "What is quantum computing?"}],
            },
        },
    ]
    try:
        response = client.beta.messages.batches.create(requests=batch_requests)
        return response.id
    except Exception as e:
        print(f"Error creating batch: {e}")
        return None

complex_batch_id = create_complex_batch()
print(f"Complex batch ID: {complex_batch_id}")
```